**Q: Linux host, environment key in hand. How do I get a Claude Managed Agents self-hosted worker running and keep it picking up sessions?**

Create a working directory and start the `ant` CLI's polling worker in it:

```bash
sudo mkdir -p /workspace && sudo chown "$USER" /workspace
ant beta:worker poll --workdir /workspace
```

This always-on worker serves the queue of your `self_hosted` environment (beta). It reads `ANTHROPIC_ENVIRONMENT_KEY` and `ANTHROPIC_ENVIRONMENT_ID`, which you export beforehand, and keeps polling until you stop it.

On Linux, `/workspace` is the directory to choose, as it's where Anthropic's cloud sandboxes keep skills and repositories. If you leave off `--workdir`, the worker uses whatever directory you launched it from.